**As I understand it, a Claude Tag channel must always have Claude disabled before removal. How does that work under zero data retention, where the setting is locked?**

The disable-first step doesn't apply there. Under a restricted compliance configuration, of which zero data retention is one example, you can't change the channel's `enabled` setting, the one that controls whether Claude is on. Removal goes through even when Claude is on in the channel.

So from that first step, all you need is the channel's `slch_` ID. Outside such configurations, the Claude Tag API usually rejects a removal while Claude is on, which is where the habit of setting `enabled` to `false` comes from. The Claude Tag API is a beta that only Claude Enterprise organizations can use.